**Questions and answers about integrations in Claude for Small Business**

*What happens when an app has no native connector?*
A connector is the link between Claude and an outside tool. The partner statement about Zapier in Anthropic's announcement says owners can connect the apps they already use, including those without a native connector. The month-end close gives a concrete case. When a POS (point-of-sale system) lacks a connector, the owner types `/build-connector` or asks "connect my POS", and Claude either goes through Zapier or builds a connector.

*Can a bookkeeper's manual adjustment be kept?*
Yes. Typing `/build-agent` or asking "make this part of the close" saves it as a step in the following month's close.

*Does Claude run payroll without review?*
The partner statement about Gusto says the owner reviews and approves before any action is taken. Claude for Small Business does the prep: it checks that cash covers the run, pulls the hours, flags anything off, and stages it.

*What do online merchants get?*
Per the Shopify statement, they see live sales and inventory, get a reorder drafted before a bestseller sells out, and can make the product catalog into next week's campaign. Per the TikTok statement, one conversation can take an owner from an idea to a live TikTok campaign, and the owner can understand what it returned.

*How are HubSpot and Clay described?*
The HubSpot statement covers new leads, each of which is answered, followed up, and logged to the CRM (customer record system). The Clay statement covers outbound: Clay finds prospects, scores them against the business's best customers, and says what to lead with. The owner chooses who is contacted.